**Q: Honestly, I don't have time to read every annual filing. Does Bigdata.com in Claude claim to cut that down?**

Yes, that is one of the pitches in Bigdata.com's Claude marketplace listing, which says, "Read every 10-K so you don’t have to." A 10-K is one of the SEC filings in its coverage. The listing describes the workflow this way: a user asks about a company and receives the filings, transcripts and estimates that matter. Those materials come back ranked, cited and collapsed into one answer. So the claim is that Bigdata.com picks out the relevant documents, orders them, attaches citations and merges them into a single response, sparing the user from going through each 10-K personally.